A call-center supervisor wants to know how often handing a caller to another agent fails, and how often inviting a third person onto the line goes unanswered. Her analyst, Nadia, needs the event numbers to count.

Zoom RTMS lists them in RTMS_ZCC_VOICE_EVENT_TYPE, its enum for Zoom Contact Center voice events, documented in the partner-built Zoom plugin for Claude. Transfer events run from 18 to 23: 18 TRANSFER_INITIATED, 19 TRANSFER_CANCELED, 20 TRANSFER_ACCEPTED, 21 TRANSFER_COMPLETED, 22 TRANSFER_REJECTED and 23 TRANSFER_TIMEOUT. Conference events run from 24 to 28: 24 CONFERENCE_CANCELED, 25 CONFERENCE_PARTICIPANT_CANCELED, 26 CONFERENCE_PARTICIPANT_INVITED, 27 CONFERENCE_PARTICIPANT_REJECTED and 28 CONFERENCE_PARTICIPANT_TIMEOUT. For handoffs, Nadia compares counts of 19, 22 and 23 against 18. For invitations that timed out, she compares 28 against 26. Accepted (20) and completed (21) are distinct events, so she tallies them separately.